Prioritizing warm accounts, expansion candidates and intent signals calls for records of accounts already in the Common Room workspace, and the Common Room plugin's Prospector usage guide assigns those jobs to `Organization`. Planning a territory or building a top-of-funnel list calls for net-new companies, which the same guide assigns to `ProspectorCompany`. The partner-built plugin is published in anthropics/knowledge-work-plugins on GitHub.